**The built-in GitHub connector's server and proxy authentication**

The built-in GitHub connector's server in Claude Desktop on 3P gets the proxy's address and no credential. A proxy that signs devices in with NTLM or Kerberos therefore refuses it. The workaround is a local forwarding proxy on the device, for example Cntlm or Px, that authenticates to the corporate proxy. The OS proxy settings or the `egressProxyUrl` key (Claude Desktop 1.44121.1 or later) should point at that local proxy.